**Backing a PASS or FAIL with evidence**

"Y-axis is labeled 'Revenue ($)' but X-axis has no label" is the kind of note that should accompany a verdict on an Agent Skill's output: it points at what the run produced, where a bare opinion would not. Going through a test case's assertions (its verifiable statements about the output) one by one, comparing each with the real outputs and recording PASS or FAIL with such evidence is called grading.